To let Claude know when to invoke a Claude Code plugin skill, an author should write down the specific phrases a user might say, the keywords that signal the skill is relevant, and the topic areas it covers. That advice comes from `example-skill`, the reference template in anthropics/claude-plugins-official. All three kinds of information belong in one place in SKILL.md, a field the template describes as crucial: `description`.